Before a Claude Code session can be stored as a summary, its content has to be pulled out and filtered. Only after that does Claude Haiku write the summary, which lands in a daily buffer that collects entries for the day. These two stages, extraction with filtering and then Haiku summarization, open the layered memory pipeline of the Remember plugin on the Claude marketplace.